**We still run a Sonnet model that predates Claude Sonnet 4.6. If I send the full history back, thinking blocks and all, am I wasting context?**

You aren't. On Sonnet models earlier than Claude Sonnet 4.6, the Claude API automatically strips thinking blocks of previous turns (the thinking Claude generated in those turns) from the conversation history when you pass them back. This preserves token capacity for conversation content, and you don't have to remove the blocks yourself. The same default applies to Opus models before Claude Opus 4.5 and to all Haiku models through Claude Haiku 4.5. Keep the cutoff in mind if you upgrade: Claude Sonnet 4.6 and later Sonnet models keep previous thinking blocks by default.